**The copyright rule in k12-check-for-understanding**

The copyright rule in `references/math.md`, the math reference of the `k12-check-for-understanding` skill in Anthropic's `k12-teacher-skills` repository, places two limits on Claude as it builds a formative math check. First, it must never reproduce retrieved problem text, contexts or teacher notes verbatim. Second, it must never name the curriculum, publisher or research source. The rule is listed right after the six rows of the meta block, the labeled description of the check.